Reordering supplies for a dozen restaurant kitchens went smoothly until the agent reached a large purchase that a manager must approve, and everything stopped. The client that follows dynamic workflow runs in Claude Managed Agents (beta) only handles custom tool calls already permitted. Python uses a match guard:

```python
case "agent.custom_tool_use" if event.evaluated_permission == "allow":
```

TypeScript leaves the case early:

```typescript
if (event.evaluated_permission !== "allow") break;
```

A call paused for confirmation (under `always_ask`, or `auto` with no determination) has `evaluated_permission` set to `ask`, skips this code, and waits indefinitely. The fix is a separate branch that answers each `agent.tool_use`, `agent.mcp_tool_use` or `agent.custom_tool_use` marked `ask`. It should deny when nobody is there to decide. Approving every call is the wrong shortcut, because it turns `always_ask` into always allow.